When one self-hosted Claude Managed Agents server records a session event and a client is streaming that session from a different server, the event waits at most about `25ms` by default to reach the stream. The wait exists because every server on the `postgres` store backend polls the database for new events in the sessions being streamed by its own clients. The polling period is the setting `store.event_poll_interval`.